**Questions and answers: Montgomery County Food Bank's planned use of Claude for strategy**

*What did the food bank plan to do next with Claude?*
According to Anthropic's case study, Scott Burns, President and CEO of Montgomery County Food Bank in Texas, planned to use Claude Fable on the organization's strategic plan and aimed to complete it by year end. The food bank was also adding a GPS routing system that year.

*What did Burns want the analysis to tell him?*
He wanted an estimated return for each fundraising and program effort. With those estimates he could direct resources to the places where they reach the most neighbors.

*What earlier analysis had Claude done for the leadership team?*
Burns had downloaded Form 990 filings, the financial statements nonprofits publish, from local peers and similarly sized food banks nationwide. Claude compared government and donor funding, pounds distributed, meals and fundraising efficiency. Burns said this kind of previously unattempted work was Claude's largest effect so far, and without Claude the benchmarking would have needed a consulting firm.

*How tight is the budget that these decisions govern?*
The case study says 96% of donations go directly to programs, and that lower operating costs let the food bank deliver more food while overhead stayed near 4%.

*How did Burns expect his own role to change?*
He expected the biggest impact to be doing new and impactful things that had been out of his reach, and he said, "I'm going to be a much better steward of dollars as a result of this capability."